`anthropic.lib.tools.mcp` supplies four Python functions for converting Model Context Protocol (MCP) objects into Claude API forms. It comes with the Anthropic SDK's `mcp` extra, which needs Python 3.10 or later.

```python
from anthropic.lib.tools.mcp import (
    async_mcp_tool,
    mcp_message,
    mcp_resource_to_content,
    mcp_resource_to_file,
)
```

`async_mcp_tool(tool, mcp_client)` prepares an MCP tool for `client.beta.messages.tool_runner()`. `mcp_message(message)` handles a prompt message. `mcp_resource_to_content(resource)` yields a content block, and `mcp_resource_to_file(resource)` yields a file object to upload.